A developer maintains a travel-planning assistant on the Claude API and wants to cut the wait on long conversations by sending only new messages on each call. She searches the codebase for anything that does this, finds nothing, and drafts a ticket to add it.

The feature she wants is a message thread, which lets each call after a conversation's first carry only its new messages. It may already be active in her app. An SDK helper or tool runner can add the `thread` field itself, so its absence from application code proves little.

Before building anything, she should capture a request as it is actually sent and look for `thread` in it. If the field is present, her current timings already include the effect, and adding it by hand is not a new latency improvement.